**True or false: five claims about data and Claude's web fetch tool**

Web fetch lets Claude read the full content of a webpage or PDF. ZDR below stands for zero data retention.

**"Every version of web fetch has the same ZDR status."** False. The tool is ZDR eligible, subject to restrictions on Covered Models, but `web_fetch_20260209` and every later version is left out of Legacy ZDR and EFS ZDR by default.

**"The newer versions are left out because of a feature that cannot be disabled."** False. The feature is dynamic filtering, where Claude writes and runs code that keeps only the relevant parts of fetched content. It is turned off by setting `allowed_callers` to `["direct"]` on the tool, as in this Python SDK call:

```python
import anthropic

client = anthropic.Anthropic()

response = client.messages.create(
    model="claude-opus-5-6",
    max_tokens=4096,
    messages=[{"role": "user", "content": "Summarize https://example.com/article"}],
    tools=[
        {
            "type": "web_fetch_20260209",
            "name": "web_fetch",
            "allowed_callers": ["direct"],
        }
    ],
)
```

**"A ZDR-eligible tool is also HIPAA eligible."** False for web fetch. Its HIPAA status is "not eligible", whatever its ZDR status.

**"The fetched site might keep a record of the request."** True. The page content is returned to you in the API response, while the publisher might retain request data such as fetched URLs and request metadata under policies of its own.

**"These terms are tied to a specific endpoint."** True. Both statuses, ZDR eligible with restrictions and HIPAA not eligible, are given for `/v1/messages` when the request uses the `web_fetch` tool.